**Less time left than expected on a run**

Time spent paused is deducted from a run's time limit, so a long agent pause on a self-hosted Claude Managed Agents server leaves less room for the remaining work. The deduction goes on after the unpause, because lifting the agent's pause doesn't restart what paused with it. To get progress again, message the session and ask the agent to resume the run. This applies to each workflow run that paused along with the agent.